**Q: Same objects-only allowlist on two machines, but MCP Apps in Code sessions load freely on one and load nothing on the other. Why?**

The result depends on how each device is configured. In Claude Desktop on third-party (3P), version 20.3155.0 or later, entries in `allowedEgressHosts` can be objects, such as `{ "host": "*", "tools": ["WebFetch"] }`. When every entry is an object, there are two cases:

* **A device whose only configuration is a local configuration file**: the list doesn't limit what MCP Apps in Code sessions load, and it doesn't turn on the sandbox in Code sessions.
* **Other devices**: MCP Apps in Code sessions load from no website.

To keep these closed, also add the entry `"none.invalid"`, which matches no website, and leave `builtinBrowserAllowedDomains` empty.